A paralegal has just set up deadline tracking for his company's entities and wonders why one filing is marked overdue while another shows no clear answer at all. In the entity-compliance skill of the corporate-legal plugin (anthropics/claude-for-legal), Claude sets each filing's initial status in `compliance-tracker.yaml` by four rules. They depend on `last_filed`, the date the filing was last made, and `formation_date`, the date the entity was formed:

- `current` applies if `last_filed` is within the current filing period.
- `due_soon` applies if the filing is due within 90 days and has no `last_filed` for the current period.
- `overdue` applies if the due date has passed and there is no `last_filed` for the current period.
- `unknown` applies if `formation_date` is missing or the state is not in the reference table.

His unclear filing is `unknown`, a status that needs manual confirmation.